Marta is a data analyst whose work laptop runs Ubuntu on an arm64 chip. She had been borrowing a colleague's Mac whenever she wanted to use Claude's desktop app, because she assumed it would not run on her own machine.

That detour became unnecessary with Claude Desktop v1.17377.1, released on 2026-06-30. The release added Linux support: the app became available for Debian and Ubuntu, on both x64 and arm64 processors, and it was installable as a .deb package. Marta's laptop matched on both counts, distribution and architecture, so she could install the .deb directly. A teammate with an x64 Debian workstation was covered as well. Debian and Ubuntu were the distributions that the release named.

A week later, v1.19367.0 (2026-07-07) added automatic Linux updates through the Anthropic apt repository, so new versions arrived with `apt upgrade`.